**How to build a writing style guide in Claude for Outlook**

Claude for Outlook, part of Claude for M365, can build a writing style guide from your sent mail. Building it sends recent sent messages, each with its first recipient's address, to the model endpoint that your deployment uses.

1. During setup, answer the request to learn your style. It appears if Claude can already reach the mailbox.
2. To do it later, open Settings and find "Learn my writing style" under Writing style. The button is present wherever the add-in has a per-user key to mark the guide as yours.
3. Select the button and read its statement of what Claude will read.
4. Confirm. The read runs after this step.
5. To relearn your style, use the same button and confirm again.

One agreement allows one read, and the add-in stores no standing agreement. Loading the add-in, opening a new chat, a change of user, a timer, and an earlier failed attempt do not start a read.

**If a guide already exists.** Earlier versions built the guide without asking. What happens to such a guide depends on its state:

- When the chat pane can tell that the guide is yours, it asks whether to use or delete it. Neither answer reads any mail.
- When it cannot tell, for example because you edited the Voice pattern or Notes lines, the guide stays in the field and is not sent. Settings says so.
- When you have removed enough of its labelled lines, the add-in treats the remainder as your own text and sends it with chat requests.